**Restoring access to a Google Cloud project**

Aiko maintains a translation service for a museum's audio guides. A recheck of her connected Google Cloud project returned an access error. She is about to copy the number shown on screen into a form, and that is the wrong value.

When a refresh in Claude Platform's Verification Portal says “Couldn’t verify access”, the fix is to grant access to the linked account again:

1. Go to the **Linked accounts** page and click **Link account**.
2. Enter the same account. For a Google Cloud project, type the project ID rather than the number that the page lists.
3. Run the setup that the portal displays.
4. Click **I’ve granted access**.
5. Click **Verify**.

AWS accounts and Azure subscriptions follow the same sequence, apart from the project ID detail. Aiko's project remains linked while she works through the steps.